The TRES Finance Transaction Ledger report (`BASIC_RAW_TRANSACTIONS`) has eleven key columns listed in the TRES Finance report catalog: Timestamp, Sender Address, Receiver Address, Token Amount, Fiat Value, Classification, Chain, TX Hash, Wallet Name, Sub Type and Is Internal. The catalog gives it four use cases: daily transaction monitoring, sharing transaction data with external parties, feeding downstream systems and producing filtered ledger exports.